Only an owner of an organization can share a brand's design record with everyone in it or set that record as the default in Claude. No owner role is needed to create one, use it or share it with specific people, since anyone with access can do those things. These are the permissions for design systems, the beta feature that teaches Claude a brand on Pro, Max, Ultra, Team and Enterprise plans (not Free).